`option.WithAPIKey` is a client option in the Anthropic Go SDK that hands a specific API key to the Claude API client. It goes in as an argument to `anthropic.NewClient`. Reserve it for situations in which a particular key must be injected; otherwise `anthropic.NewClient()` without arguments picks up credentials from the environment.

```go
client := anthropic.NewClient(
    option.WithAPIKey("your-api-key"),
)
```